**The attempt as the unit of server-side fallback**

With server-side fallback, a beta feature of the Claude Messages API, one request can run on more than one model. The requested model goes first, and if a safety classifier declines the request, the API can run it again on a fallback model. Each of those runs is an *attempt*. The app sees a single response, but billing, capacity, settings and timing are easiest to understand attempt by attempt.

Billing follows the model that did the work. A request to `claude-opus-5-5` that hands over to `claude-opus-5` has two attempts, and each is charged at its own model's prices. The response's `usage.iterations` array lists them with their models and token counts, and the fallback model's entry has the type `fallback_message`.

Capacity is divided the same way. The first attempt draws on the rate limits of the requested model, and the second draws on those of the fallback model. When the fallback model has no room left, the app receives the refusal. The volume of refusals that an app expects is therefore the figure to use when sizing the fallback model's limits.

Settings may differ between attempts. A request can ask for an effort level, a thinking type or fast mode that the fallback model lacks. That model then runs with its own default for the setting, and the API returns no error about the change.

Time accumulates across attempts. If the requested model refuses before producing any output, the user waits through that declined attempt, and it is counted in the time to first byte.